**Support ticket prep: I want the unprocessed body, headers and status of a Claude API call made from C#. Is there a special method for each endpoint?**

A single prefix covers them. In the Anthropic C# SDK, `WithRawResponse` can precede any HTTP method call, on a client or on a service, and it gives you access to the status code, the response headers and the raw body:

```csharp
using Anthropic;
using Anthropic.Models.Messages;

AnthropicClient client = new();

MessageCreateParams parameters = new()
{
    MaxTokens = 1024,
    Messages = [new UserMessageParam { Content = "Hello, Claude" }],
    Model = Model.ClaudeOpus5_6,
};

var response = await client.WithRawResponse.Messages.Create(parameters);
var statusCode = response.StatusCode;
var headers = response.Headers;
```

Without the prefix, `client.Messages.Create(parameters)` returns the deserialized `Message`. The `parameters` object is built the same way in both forms.